An operations engineer shares his team's agent know-how by copying folders between laptops. The team already runs Model Context Protocol (MCP) servers, and he asks whether the same protocol could be the route by which agents find and receive that know-how.

The MCP Skills Over MCP working group works on this question. It focuses on how agent skills are discovered, distributed, and consumed through MCP, which spans finding a skill, delivering it, and using it. The group has three leads: Ola Hungerford, Peter Alexander, and Sambhav Kothari. Its Discord channel is `#skills-over-mcp-wg`. Skills Over MCP is one of the active MCP working groups, which run under charters and deliver concrete outcomes such as SEPs, extensions, and code.